Where data is stored and where tokens are processed are two separate questions for a Claude Managed Agents deployment, and a compliance review is answered by two settings together. Storage location comes from an immutable workspace setting named `workspace_geo`. Processing location for an agent's model requests comes from the beta `inference_geo` field in its `model` config. Pinning that field neither moves stored data nor restricts what the agent is able to read.